**Which file to edit when adapting the Python bootstrap example**

An administrator adapting Anthropic's Python bootstrap reference server for Claude in Office can normally leave the application code in `app.py` untouched. The one case its README gives for opening that file is a tenant whose Entra tokens lack the `groups` claim, where the `groups = ...` line has to be replaced. For every other customization, the README directs you to a single file, `config.py`.